**I make custom slash commands in Claude Code by dropping files in `.claude/commands/`. Is that still the way to save a reusable prompt?**

It still works, but it's the legacy path. Commands have been merged into skills, and the skill form is preferred. Both of these create the command `/ship`:

```
.claude/skills/ship/SKILL.md
.claude/commands/ship.md
```

With a skill, the folder name becomes the command. You write `SKILL.md` in plain English with no special syntax, and the easiest route is asking Claude to write it for you. The advantage of the skill form is that it gives you a folder for supporting files such as reference docs, templates and helper scripts.